**Q: Am I right that Claude won't write a clock time into the payroll system unless I gave it that time myself?**

Yes, that is how the payroll-prep skill in Anthropic's small-business plugin is written. It tells Claude not to write a punch (a clock-in or clock-out time) that the owner did not state. The tool involved is `record_time`, and the skill puts two conditions on it: it carries only times the owner gave, and it is used only after the owner has seen the entry. So if an employee forgot to clock out, Claude does not record an estimate. The owner supplies the time, Claude shows the entry, and only then can that time be written with `record_time`.